An auction site's Python worker writes lot descriptions around the clock. A separate process holds the AWS credentials and supplies temporary tokens for Claude Platform on AWS. The developer builds one client at startup and assumes the SDK will renew the token.

It won't. A short-term API key comes from AWS's token generator and is passed to the beta `AnthropicAWS` client exactly like a key generated in the AWS Console:

```python
from token_generator_for_aws_external_anthropic import TokenGenerator
from anthropic import AnthropicAWS

token = TokenGenerator(region="us-west-2").get_token()

client = AnthropicAWS(api_key=token, aws_region="us-west-2")
```

In this design, `get_token()` runs in the credential-holding process and the worker constructs the client. A token lasts at most 12 hours, or less if the AWS credentials expire sooner. When it expires, generate a new token and construct a new `AnthropicAWS` client with it.